**Briefing: the G2 plugin on the Claude marketplace**

G2 has a plugin listing on the Claude marketplace at claude.com/marketplace/plugins/g2. Its tagline is "Bring real buyer signals into AI workflows," and the listing carries an "Add to Claude" link. The product behind it is the G2 MCP server, which comes with a set of named tools.

**What it brings in.** Two kinds of information from the G2 platform are named: Buyer Intent and review insights. The listing describes both as arriving in real time, and it places them in "AI workflows" generally.

**What AI can summarize with it.** According to the listing, the server lets AI summarize three things drawn from G2:

1. in-market buyer research
2. competitive interest
3. customer sentiment

**What teams are said to do with it.** The listing claims that teams can automatically prioritize accounts, personalize outreach, inform messaging and uncover market trends. It sums these uses up as "turning trusted, first-party buyer data into action." The words "trusted" and "first-party" are the listing's own description of the buyer data.

The description moves through three steps. Buyer Intent and review data come from the G2 platform through the server, AI condenses that data into summaries of research, competitive interest and sentiment, and a team applies it to accounts, outreach, messaging and trends.